`vectordb.search(query)`, a method of the `VectorDB` class defined in the Claude Cookbook's Text to SQL guide (September 23, 2024), finds the schema columns closest to a question. Each result holds a `similarity` score and the column's `metadata` (table, column and type). In the Python example below, the guide's top matches were `employees.salary` (about 0.73), `employees.department_id` (about 0.73) and `departments.name` (about 0.68).

```python
test_query = "What is the average salary of employees in each department?"
results = vectordb.search(test_query)
for result in results:
    print(f"Similarity: {result['similarity']}, Metadata: {result['metadata']}")
```